Tomás is building a shopping assistant whose Model Context Protocol (MCP) server lets a model add items to a basket over several tool calls. His prototype kept the basket attached to the connection's session. Now he is targeting MCP specification revision 2026-07-28 and wonders where the basket should live.

That revision removed protocol-level sessions and the `Mcp-Session-Id` header from the Streamable HTTP transport (SEP-2567), so a session can no longer hold the basket. Servers that need state across calls use explicit, server-minted handles instead: the server creates an identifier for the state, and that identifier is passed as an ordinary tool argument. For Tomás, the server mints a handle when the basket is created, and each later tool that touches the basket takes the handle as one of its normal arguments to find the right basket.